Lucía, a site reliability engineer, tracks certificate expiry dates by hand in a spreadsheet. She would rather fill the row for a tunnel's certificate from a live lookup.

The Get Tunnel Certificate endpoint of the Claude Tunnels API supplies the data. A 200 response to `GET /v1/tunnels/{tunnel_id}/certificates/{certificate_id}` has seven fields:

```json
{
  "id": "id",
  "archived_at": "2019-12-27T18:11:19.117Z",
  "created_at": "2019-12-27T18:11:19.117Z",
  "expires_at": "2019-12-27T18:11:19.117Z",
  "fingerprint": "fingerprint",
  "tunnel_id": "tunnel_id",
  "type": "tunnel_certificate"
}
```

The fields `archived_at`, `created_at` and `expires_at` are timestamps in the form shown, and `type` is `"tunnel_certificate"`. Lucía copies `expires_at` and `fingerprint` into her sheet, keyed by `id` and `tunnel_id`. Her job sends the required `anthropic-beta: mcp-tunnels-2026-06-22` header, and she reviews it periodically because the Tunnels API is in research preview and may change without a deprecation period.